**If I flip off Claude Code sign-in in the Enterprise Admin Console, does that cut everyone off instantly?**

Not everyone. After you turn off **Allow sign-in from Claude Code in terminals and IDEs**, Claude Code won't start for developers who are signed in, and it shows them why. A session that was already open is different: it can keep using your connection (the provider or gateway on your **Connection** page) and the settings it already has until the developer exits it. If you need that session's model requests to stop sooner, remove the developer's access to your provider or gateway.